# Why an MCP tunnel with your own certificates needs active care

An MCP tunnel in Claude Enterprise can use a server certificate from one of two places. Either the setup component issues it, or you issue it from your own certificate authority (CA). The choice decides who handles renewal. With a setup-issued certificate, your job is to check that renewal runs. With a certificate you issued, no job renews it, and requests through the tunnel fail once it expires. You must therefore renew it before the expiry date.

Trust rests on the CA. The tunnel accepts a server certificate only when the CA behind it is active on that tunnel, so the CA is added first and certificates from it are deployed afterward. Adding one calls for OpenSSL 3, an Owner of the organization, and a `ca.crt` file from a CA that is dedicated to the tunnel and satisfies the CA certificate requirements. A newly added CA can take time to apply, so allow 1 minute before deploying anything it signed.

A trust mistake is hard to see from inside your own infrastructure. The tunnel's proxy has no way to detect that the tunnel doesn't trust the certificate it is serving. The tunnel stack keeps looking healthy while every request fails. For that reason, each server certificate you issue is checked before deployment, not after.

Renewal itself has four parts: issue a new `tls.crt` and `tls.key` from your CA, check them, write both files to each install, and confirm that the proxy loaded them. The proxy picks up the new certificate without a restart. The same procedure applies when you need to add a hostname to the certificate.